Before writing any code for a chemistry homework helper, a solo developer wants to pick a Claude model whose declined requests the API can hand to another model, so that she has no retry logic to maintain.

That capability is server-side fallback, in beta on the Messages API through the Claude API and Claude Models on Google Cloud (Anthropic managed). Ten models support it:

| Family | Supported versions |
| --- | --- |
| Claude Fable | 5.2, 5.1, 5 |
| Claude Mythos | 5.2, 5.1 |
| Claude Opus | 5.6, 5.5, 5 |
| Claude Sonnet | 5.6, 5.5 |

She chooses Claude Sonnet 5.6 and lets Anthropic's recommendation for the refusal's category decide the fallback. In Python:

```python
client = anthropic.Anthropic()

response = client.beta.messages.create(
    model="claude-sonnet-5-6",
    max_tokens=1024,
    fallbacks="default",
    messages=[{"role": "user", "content": "Why is this reaction exothermic?"}],
    betas=["server-side-fallback-2026-07-01"],
)
print(response.model)
```

With `"default"`, a category that has no recommended model stays refused. For a model outside the table, client-side fallback is the alternative.